The "GitHub" option in a Claude project adds repository content to the project knowledge. The steps are:

1. Click the "+" button in the upper right corner of the project knowledge section.
2. Select "GitHub" from the drop-down.
3. Search your accessible repositories, or paste a repository URL.
4. Choose specific files and folders in the file browser.

The selection then joins the project knowledge, where Claude can access and process it. If you aren't authenticated with GitHub, you are redirected there to authenticate first.